**The uncategorised count when Zoho Books is not connected**

The uncategorised count is the number of bank-feed lines that the owner has not yet coded in Zoho Books. When the connector is not connected, it comes from the Zoho Books Banking screen. The month-end-prep skill in Anthropic's small-business plugin gives Claude two options: ask for the count as a fourth item alongside the three exports (Profit and Loss, Account Transactions, bank statement), or say in the close packet that it was not available.